**`status.healthy` and `status.last_checked_at` during a catch-up**

`status.healthy` and `status.last_checked_at` are the bucket fields to read when you catch up on missed customer-owned storage events from organization webhooks (Claude API, beta). List your buckets and look at each one covered by Anthropic's daily check. A `status.healthy` of `false` calls for the steps you'd follow for a storage event, which start with telling your Anthropic account team at once. A `status.last_checked_at` more than 2 days old should also be reported to that team.